At a ski resort, the operations team generates slope reports with Claude from an office whose network seems to hang up on quiet connections. The developer starts sketching a background thread meant to keep each connection looking busy.

Part of that job is already done. The Anthropic Python SDK sets a TCP socket keep-alive option in order to reduce the impact of idle connection timeouts on some networks. No code is needed to turn it on.

Two caveats matter. First, the option lessens the effect rather than promising to remove it, so for longer-running requests the streaming Messages API is still worth considering, and a large `max_tokens` value without streaming is best avoided. Second, the keep-alive can be overridden by passing a custom `http_client` option to the client, so the developer should check whether the resort's code supplies one.